Type-safe validation of tool inputs and a tool runner, which handled tools automatically in conversations, were added to Anthropic's TypeScript and Python SDKs on September 17, 2025. The goal was to make tools for the Claude API simpler to create and to execute. Both capabilities shipped in beta under one name, tool helpers.